**Briefing: keeping placeholder designs away from the owner**

*Subject.* How social-content-engine, a skill in Anthropic's small-business plugin, is meant to prevent and repair broken Canva designs, according to its gotchas file.

*Risk.* Canva autofill fills a template's fields, and an image field expects a valid `asset_id`, the identifier of an uploaded asset. The file reports that an empty string, a file path, a URL, or a stale or invalid `asset_id` triggers no error. Canva instead draws the template's default placeholder graphic, for example a generic landscape with clouds and hills. The design appears finished, yet its hero image is stock art and not the owner's product photo.

*Prevention.* Claude is given a fixed sequence: build the calendar, inventory each autofill field slot by slot, upload the product images that are missing, and confirm all field values with the owner. Parallel generation starts only then, with every field pre-populated. Sending all `POST /autofills` requests immediately after the calendar is built is the named failure mode.

*Why a partial batch is withheld.* The file gives this as the message to avoid:

```
Week 1 designs are ready:
[Option A — real preview]
[Option B — real preview]
[Option C — real preview]
[Option D — Show Image placeholder]
Which one should I use?
```

An owner who sees that one gray "Show Image" rectangle stops trusting the rest of the carousel, although those designs are fine.

*Repair.* When a single design fails through a job error, an expired preview URL or a rendered placeholder, Claude is to regenerate only that one with the correct `asset_id`, export it again and verify it again. The batch is shown once all designs have permanent, verified previews. After a second failure, Claude asks the owner to choose among skipping it, swapping the template and trying a different photo.